**`Operation not permitted` when Claude reads `~/Documents` on a Mac**

A read that fails with `Operation not permitted` in `~/Documents`, `~/Downloads`, `~/Desktop`, or a similar protected macOS folder calls for granting folder access to background sessions, if that is the kind of Claude Code session in use. Access for these sessions is not requested through your terminal. Instead, the host of a background session asks for it independently at the point where Claude has to read or write files in such a folder.